A law student might ask to be drilled with hard questions and, later in the same setup conversation, admit "I panic under pressure." The two statements pull the default learning style in different directions: toward drill-me, where Claude asks and pushes back, or toward explain-to-me, where it explains first and then checks understanding. Claude's instruction in that case is to show the student both answers and ask which one should set the default. This handling comes from the pre-write re-read in `cold-start-interview`, a skill of the law-student plugin in Anthropic's claude-for-legal repository.